The List chats endpoint of the Claude Compliance API returns chat metadata, and a basic curl call to it needs no query parameters:

```bash
curl https://api.anthropic.com/v1/compliance/apps/chats \
    -H 'anthropic-version: 2026-10-21' \
    -H "Authorization: Bearer $ANTHROPIC_COMPLIANCE_API_KEY"
```

This request sets `anthropic-version` to `2026-10-21` and reads the compliance API key from the `ANTHROPIC_COMPLIANCE_API_KEY` environment variable. The key travels as a Bearer token inside the `Authorization` header.